**Q: Does the PowerPoint skill for Claude come with ready-made color schemes?**

It offers ten, as inspiration. The pptx skill in Anthropic's anthropics/skills repository lists named palettes of three colors each: a primary, a secondary and an accent, given in hex. Midnight Executive, for example, has `1E2761` (navy) as primary, `CADCFC` (ice blue) as secondary and `FFFFFF` (white) as accent.

The other nine are Forest & Moss, Coral Energy, Warm Terracotta, Ocean Gradient, Charcoal Minimal, Teal Trust, Berry & Cream, Sage Calm and Cherry Bold. Alongside the list, the skill tells Claude to choose colors that match the deck's topic instead of defaulting to generic blue.